# What arrives inactive after an import into Claude Desktop

In Claude Desktop connected to Claude for Government, data can arrive by two routes: the import from Claude for Government Web (the web app), or a zip file exported from Claude Desktop on another computer. Several kinds of imported content wait for the user's approval before they take effect.

**Conversations.** An imported conversation appears in the sidebar, and the user continues it by sending a message. On that first message, Claude Desktop displays a **Resume imported session?** prompt, and clicking **Trust and resume** lets the conversation go on. The prompt appears once for each imported conversation, whichever route it came by.

**Project instructions.** A project that had instructions carries a notice on its page saying that they came from an import. Claude does not follow them until they are accepted. **Review instructions** opens them for editing and saving, while **Use as is** accepts them unchanged. Version matters here: Claude Desktop releases earlier than 1.25927.0 follow imported instructions straight away.

**Skills, plugins, and scheduled tasks.** During a zip file import, Claude Desktop asks whether the file is the user's own export. Choosing **Import as my own** brings conversations with their files, along with Claude's memory. Saved skills, uploaded plugins, and scheduled tasks also come across if the organization allows them, and they arrive turned off.

**Data that does not arrive.** A zip file import leaves some things behind altogether, such as sign-ins, connectors, and folders that the user added to a project or task.